**How do I know that a dynamic workflow run in Claude Managed Agents is really over, and how it turned out?**

Wait for `workflow_run.status_ended`, which is always the last status event of a run. It holds `workflow_run_id` and `result`, a union whose shape depends on `type`:

```
{"type": "completed"}
{"type": "error", "error": {"type": ..., "message": ...}}
{"type": "stopped"}
```

Branch on `result.type` first. `completed` means the workflow finished, which isn't proof that the work passed. `stopped` means the agent stopped the run or the session was archived. `error` means the run couldn't finish, and only that result has `result.error`; the event has no top-level `error` field. Managed Agents is in beta, and more `result.type` values can appear, so treat an unknown one as a run that ended some other way.